**Pull request comments: a `pause_turn` handler for a Python agent**

The agent under review uses a Claude API message thread (beta), where each continue request carries new messages and the `id` of the last response. The patch handles responses that stop with `stop_reason: "pause_turn"` like this:

```python
resumed = client.beta.messages.create(
    model="claude-opus-5-6",
    max_tokens=1024,
    messages=[{"role": "user", "content": "Please go on."}],
    thread={"type": "continue", "previous_message_id": paused.id},
    betas=["message-threads-2026-08-12"],
)
```

**Blocking.** The API rejects a new `user` message while a turn is paused. Resume from the paused response's `id` with an empty list:

```python
resumed = client.beta.messages.create(
    model="claude-opus-5-6",
    max_tokens=1024,
    messages=[],
    thread={"type": "continue", "previous_message_id": paused.id},
    betas=["message-threads-2026-08-12"],
)
```

**On the alternative you suggested.** Putting the paused response itself into `messages` fails as well, because a continue request that begins with the previous response returns an error. In general the API doesn't check submitted messages against those it holds, so resent content is either duplicated or refused. On an ordinary turn, send only what is new, typically a `user` message with the next user turn or with `tool_result` blocks for the last `tool_use`.

**Missing case.** The resume request can return a 404 error. The handler should then replay the full conversation, paused response included, in a new create request.

**Optional simplification.** With the SDK thread helper, `thread.send()` with no messages issues the empty-`messages` continue request and performs the replay after a 404. The method is `Send()` in Go and C#, and `send_message()` in Ruby.

**Scope.** All of this assumes Resumable Messages (beta) are off. A request that enables them follows other steps after a `max_tokens`, `server_timeout`, or `pause_turn` stop.